**When translation agents hold back**

Agents translating code can be too cautious about the amount of work they take on, Anthropic reports in its July 2026 article on Claude Code migrations carried out with Claude Fable 5 and Claude Opus 4.8. A possible remedy is a blunt and emphatic instruction in the prompt, explaining that the compiler will catch mistakes one step later. For code a translator cannot handle with confidence, step 3 of the six-step process has it leave a marker with a reason, to be resolved in step 4. That marker is written as:

```
// TODO(port): <reason>
```